`running` is a session status in Claude Managed Agents (beta), and it is compatible with a tool call that is waiting for you. This happens in two cases: the session uses async tools, or it has workflow runs open. In either case, answer each call when its event arrives. If the session uses async tools, include `running` sessions in your checks and look for calls that still need an answer.